**We run lots of MCP servers, skills and subagents. How can I see in Claude Code telemetry which specific one was called?**

Set `OTEL_LOG_TOOL_DETAILS=1` and read `tool_parameters` on the `claude_code.tool_result` OpenTelemetry event. It is a JSON string whose contents depend on the tool. MCP tools include `mcp_server_name` and `mcp_tool_name`. The Skill tool includes `skill_name`. The Agent tool, or the legacy Task tool, includes `subagent_type`.

One case doesn't need the flag. For Claude Desktop's in-process servers, in sessions that Claude Desktop owns, the `mcp_server_name`/`mcp_tool_name` pair is included even when `OTEL_LOG_TOOL_DETAILS` is off.